Before Claude can draw on a firm's financial research stack to produce an investment analysis, it needs connections to the platforms in that stack. For the workflow that Claude Academy teaches, this means turning on S&P Global, Daloopa and Box. These three connections are treated as required rather than optional in the use case titled "Build financial models," which covers investment analyses with models, scenario planning and risk evaluation.